**We'd like to A/B test two prompt wordings per request and flip skills on and off live in our commerce-agents deployment. What does that do to caching?**

Both break it, according to the commerce-prompt-caching skill in Anthropic's commerce-builder plugin. A prompt variant chosen per request instead of per deployment is on its list of things that break a cache hit. So is toggling a config field marked `(prompt)`, a skill or an extension on a running deployment; the skill counts each such toggle as a redeploy, because these are prompt bytes that render into the static system text or the tool list.

The same list includes a length condition: a prefix under the model's minimum cacheable length writes nothing to the cache.